Every line of the health check comes back clean, which leaves a developer at a translation agency puzzled: the new component that should connect Claude to the glossary server still sits there unconnected.

A passing result from the MCP tunnel client's `doctor` command in Claude Enterprise doesn't clear everything. There are two situations in which `doctor` passes each check although the tunnel client never connects. One is a tunnel at capacity. The other is a log that shows `exceeds limit 100`. Both need a separate look.

On Docker Compose, the developer reads the log from the deployment directory:

```bash
docker compose logs tunnel-client
```

The developer searches it for `exceeds limit 100` and for signs of capacity. A client refused at the limit waits and repeats `relay authenticated`, and logs `relay reports this tunnel at capacity` only in about the first minute. Research preview tunnels need release 3.0.0 or later.